Rootly is a plugin listed in the Claude plugin marketplace at claude.com/marketplace/plugins/rootly. It provides full-lifecycle incident management from the IDE and covers four areas: deploy safety, incident response, on-call management and retrospectives. The listing describes the plugin, which is powered by Rootly, as a way to prevent incidents before deploy, respond in real time and learn from post-mortems.